**Decision guide: controlling which agents reach which MCP servers**

A Claude Managed Agents (beta) multiagent session mixes a lead agent, predefined agents (saved agents you list in `predefined_agents`) and inline agents (unsaved agents defined when work is handed out). The settings below belong to the `multiagent_20261001` type, which Amazon Bedrock doesn't support.

**You want a predefined agent to have narrow access.** Declare just the servers it needs in its own definition. Servers and tools are per agent, so a server declared on one subagent stays out of reach for the lead.

**You want to narrow an inline agent.** Trimming a definition can't work here, because an inline agent has none. It uses whatever MCP servers and tools the agent run by the session has.

**You want only agents you have listed to do work.** Disable `inline_agents` under both `subagents` and `workflows`, and put at least one agent in each list:

```json
{
  "multiagent": {
    "type": "multiagent_20261001",
    "subagents": {
      "type": "enabled",
      "inline_agents": { "type": "disabled" },
      "predefined_agents": ["agent_01J8XkN5uT3vHpLqRfWdY2"]
    },
    "workflows": {
      "type": "enabled",
      "inline_agents": { "type": "disabled" },
      "predefined_agents": ["agent_01Lm4cV8yQ2tNs7XbKdR5h"]
    }
  }
}
```

Each of those lists has room for up to 20 unique agents, counted separately, and the lead may run multiple copies of a subagent within the session's thread limit.

**You want different servers for one session.** Send agent configuration overrides when creating the session. They can replace the MCP servers of the agent the session runs, along with those of its `self` copies (copies enabled by listing `{"type": "self"}`).